The database backup in a self-hosted Claude Managed Agents upgrade needs the old Docker Compose stack's database, so only sandboxes are stopped: `docker compose stop sandbox` from the old Compose directory, or `docker compose stop sandbox cma-egress` with the egress gateway. Before that, once sessions are finished, give idle sandboxes time to save memory store files. The default wait is 2 minutes, calculated as 1 minute more than `CMA_SANDBOX_MAX_IDLE` in the old `.env`.